To change the key that opens a file's diff in Claude Code's earlier diff viewer (`/diff` outside fullscreen rendering, `cc-plugin-diff` disabled) without touching other lists, add a block like this to `keybindings.json`:

```json
{"bindings": [{"context": "DiffDialog", "bindings": {"o": "select:accept"}}]}
```

From v2.1.283, the file list follows the Select actions, including your own `Select` bindings. `Enter` opens the chosen diff with `select:accept`, while `select:previous` and `select:next` step through files. The context that limits a rebinding to this file list is `DiffDialog`.